A deploy script for a beekeeping-log summarizer asks the identity provider for one signed token and writes it to one file. Claude API calls read that file, and the developer plans to reuse it for the step where apiaries approve paying for their usage.

Linked billing, in Claude Platform OAuth (a Beta Service), uses two JWTs:

| JWT | Used for | File named by |
| --- | --- | --- |
| Federation JWT | The operator service account, in SDK and CLI code | `ANTHROPIC_IDENTITY_TOKEN_FILE` |
| Client assertion | Requests to `auth.claude.com` | `CLIENT_ASSERTION_FILE` |

The operator service account is the developer's own account that sends billed requests. The two JWTs usually need different audiences (the client assertion's is the app's **Expected audience**), so the script should write each to its own file and point each variable at the matching one.